A general counsel, reviewing how her team uses Claude for pay questions, wants to know what happens between a question being typed and an answer coming back.

The wage-hour-qa skill in Anthropic's employment-legal plugin (repository anthropics/claude-for-legal) gives Claude a short sequence. Claude first loads the jurisdictional footprint, meaning the states and countries where the company has employees, from this file:

```
~/.claude/plugins/config/claude-for-legal/employment-legal/CLAUDE.md
```

Next Claude identifies which jurisdiction the question is about, asking if none is specified. It then answers under that jurisdiction's rule and cites it. Finally, it flags the answer when the question is a close call or when the law is shifting. The footprint itself comes from the plugin's cold-start interview, which asks where the company has employees.